**Worked Example: Expanding a Single CRISPR Mutant**

Suppose a researcher plans to make one CRISPR mutant and wants a stronger project. The scientific-problem-selection skill in Anthropic's Bio-Research plugin provides "intuition pumps", systematic prompts for research ideas, that can be applied to this plan.

**Placing the plan.** The skill's Intuition Pumps reference assumes that most biological and chemical science projects perturb a system, measure it, and analyze the data. Making a mutant is a perturbation, and the reference gives Perturbation two dimensions. Logic covers novel ways to manipulate biological systems, as when CRISPR is used for deep mutational scanning. Technology covers new tools for manipulation, as when someone develops base editors or creates whole-genome CRISPR libraries.

**Applying Pump #1, "Make It Systematic".** This pump turns any one-off perturbation or measurement into a systematic one. For a single CRISPR mutant, the reference's own suggestion is a genome-wide screen with transcriptomic readout. It makes the same move elsewhere: kinetic parameters measured across an entire enzyme family in place of one mutated enzyme, and high-throughput imaging across thousands of conditions in place of one condition.

**Applying Pump #2, "Identify Technology Limitations".** Here the fundamental limits of one's technologies are read as opportunities. Two of its examples bear on the researcher's screen. Genetic screens have precise input but imprecise output, which suggests developing high-dimensional readouts. Single-gene knockouts are performed on complex networks, which suggests developing combinatorial perturbation methods. The other two examples come from different technologies: the diffraction limit in microscopy leads to super-resolution microscopy, and the inability of DNA synthesis to make complete genomes leads to assembly methods.

The researcher now has three candidate directions: a genome-wide screen, a high-dimensional readout, and a combinatorial perturbation method.